**Q: If a project tag key has `allow_any_value` set to true, a project can be given literally anything for it, correct?**

Not quite. The `allow_any_value` boolean on a `BetaProjectTagKey` object says whether a project can be given a value that is not on the key's list. When it's `true`, a project can be given any valid value except the key's archived listed values, so those stay off limits and the value must still be valid. When it's `false`, a project can be given only the key's active listed values. Archived listed values are therefore excluded in both cases. The field appears in List Project Tag Keys results (`GET /v1/organizations/apps/project_tag_keys`), part of the Admin API for project tags, in beta for eligible Claude Enterprise organizations.